It is Tuesday morning and the usual summary has not appeared in Amara's Slack channel. She is a data team lead running the daily-brief quickstart on Claude Managed Agents, and nothing in the channel says why.

One possible cause is the budget. The quickstart's `agents/daily-brief/deployment.md` caps each run at $5.00:

```yaml
amount: "500"
```

The amount is a string in cents, so `"500"` means $5.00. A run that reaches the cap pauses rather than fails, and from the Slack channel that looks like silence. The README's advice for a missing brief is to check the deployment's runs in the Console, so that is where Amara looks.

The README also suggests tightening the cap after a week of real runs, rather than leaving it at the starting $5.00.